The result of the Workload Identity Federation (WIF) token exchange is how you verify a GitHub Actions setup for the Claude API. When GitHub's JWT is accepted, the response holds an `access_token` beginning with `sk-ant-oat01-` and an `expires_in` count in seconds. When it is rejected, the response is an opaque `401` of type `authentication_error`, and its message reads `Authentication failed` no matter which check caused the denial. The error itself gives no clue about the cause.